The owner of a job shop needs a quote from a customer drawing today, but the shop never entered its own cutting and setup data. Claude for Manufacturing still produces hours. When machining data is missing from the config profile, `quote-build` and `rfq-to-quote` derive hours from the drawing using library defaults. Those hours rank as first-principles and carry the label "library defaults, not plant data", so the owner can see they don't reflect the shop's own machines.

If a setup or tool-change figure has to be assumed, the skills use it and name it in every variance it drives. This follows the plugin's degradation map, the table of what each skill does when a setting is missing, whose rule is to state the limit instead of guessing silently.